**Q: Can Chat in Claude Desktop on third-party (3P) build a slide deck or an interactive page, or do I need a task for that? And could it update one I made in another chat?**

A: Chat can make live artifacts, which are interactive pages. It can also make designs and slide decks, but only where Design and Slides has been turned on for your deployment.

Working on something made elsewhere requires Claude Desktop 20.3155.0 or later. In those versions, Claude in a Chat conversation can list, read, and change the live artifacts, designs, and slide decks that other chats and tasks made on the same device. A deck started in a task, for instance, can be revised from a later chat. Claude changes these items only with its artifact tools.